Telemetry destinations, the OTLP endpoints that receive OpenTelemetry spans from the Claude API, have these limits on count, coverage and address length:

| Limit | Value |
| --- | --- |
| Destinations for each organization, including disabled ones | 10 |
| Workspaces that you select for a destination | 1,000 |
| Length of an endpoint URL | 2,048 characters |

Disabling a destination doesn't free a slot, because it still counts toward the 10.